**`disabled` failed on Claude Sonnet 5.6. I assume `between_tools` is the new way to turn thinking off?**

That value belongs to Claude Sonnet 5.5. Claude Sonnet 5.6 rejects both `thinking={"type": "between_tools"}` and `thinking={"type": "disabled"}`, the form used on models such as Claude Sonnet 5. Either one gets a 400 `invalid_request_error` from the Messages API. For `disabled`, the message reads:

```text
"thinking.type.disabled" is not supported for this model. Use "thinking.type.adaptive" and to minimize thinking, set "output_config.effort" to "low".
```

The other message is identical except that it names `"thinking.type.between_tools"`. The fix is what the error suggests: send `thinking={"type": "adaptive"}`, which lets the model decide when and how much to think, together with `output_config={"effort": "low"}` to keep thinking to a minimum.